**`memory_versions` in a memory store**

`memory_versions` is the SDK resource for memory versions inside a Claude Managed Agents (beta) memory store. Python reaches it at `client.beta.memory_stores.memory_versions`, and Go at `MemoryStores.MemoryVersions`. Its method set is smaller than that of its sibling resource, memories:

```
memory_stores.memory_versions  list / retrieve / redact
memory_stores.memories         create / retrieve / update / list / delete
```

No method creates or updates a memory version directly.